**Q: Do I need two different pip packages for Claude, one for my plain scripts and one for my asyncio app?**

No, one package covers both. Anthropic's Python SDK for the Claude API is published as `anthropic`, and it contains a synchronous client and an asynchronous client. Install it once:

```bash
pip install anthropic
```

After `import anthropic`, choose the class that matches your code:

```python
import anthropic

client = anthropic.Anthropic()             # synchronous
async_client = anthropic.AsyncAnthropic()  # asynchronous
```

Use `anthropic.Anthropic()` in the plain scripts and `anthropic.AsyncAnthropic()` in the asyncio app. Both classes are available from the same import, so neither project needs a separate package to get its client.